**Q: I always treated `input_tokens` as the full size of my prompt on the Claude Messages API. Since I started using the prompt cache, it doesn't seem to cover everything. What's the real total?**

`input_tokens` is one of three parts. The total input tokens for a request is the sum of these fields in the `usage` object: `input_tokens`, `cache_creation_input_tokens` (tokens used to create the cache entry) and `cache_read_input_tokens` (tokens read from the cache).

The two cache fields can be null, so guard against that. In Python, on the parsed JSON response:

```python
usage = response["usage"]
total_input = (
    usage["input_tokens"]
    + (usage.get("cache_creation_input_tokens") or 0)
    + (usage.get("cache_read_input_tokens") or 0)
)
```

For example, 50 input tokens, 0 cache-creation tokens and 4,000 cache-read tokens total 4,050.